**Q: Running Claude Code against Google Cloud's Agent Platform and hitting `Could not load the default credentials`. I exported my project ID, so I figured I was done. What am I missing?**

The project ID is only one part. First confirm that both environment variables, `ANTHROPIC_VERTEX_PROJECT_ID` and `CLOUD_ML_REGION`, are set in your shell. Then set application default credentials:

```bash
gcloud auth application-default login
```

When Claude Code is configured for Google Cloud's Agent Platform, `Could not load the default credentials` most likely means the Google Cloud CLI isn't authenticated in the current shell, so do both the variable check and the login in the shell where you run Claude Code.